**Replacing a folder of shell scripts**

Tomás, a network engineer, keeps a few shell scripts that create, look up and retire his team's entries on Claude Platform with hand-typed URLs. He is folding them into a Rust command-line tool. The entries are tunnels, and the Anthropic Rust SDK covers them with the beta resource `client.beta().tunnels()`, so he no longer has to assemble paths himself.

`create(TunnelCreateParams)` sends `POST /v1/tunnels`. `retrieve(TunnelRetrieveParams)` fetches one tunnel with `GET /v1/tunnels/{tunnel_id}`, and `list(TunnelListParams)` calls `GET /v1/tunnels`. His "retire" command maps to `archive(TunnelArchiveParams)`, which sends `POST /v1/tunnels/{tunnel_id}/archive`. Awaiting `list` returns `Page<BetaTunnel>`, a page of tunnels, while `create`, `retrieve` and `archive` each return a `BetaTunnel`. The resource has no update method and no delete method, so his tool gets neither an "edit" nor a "delete" command.

```rust
// params is a TunnelArchiveParams; awaiting yields BetaTunnel
client.beta().tunnels().archive(params).await
```